A podcast network's audit script loops over running deployments, one per machine, and collects an identifier for each trusted certificate. Its total never matches the admin page for the connection between Claude and the episode database.

The script's scope is too narrow for a Claude Enterprise MCP tunnel. An audit of the tunnel's certificate authorities (CAs) prints the CA fingerprint of each install of the tunnel. Stopped installs count. So do installs that share a cluster or a host, which means one reading per machine can miss some. There is also a rule for hosts added later: an added host uses its first host's CA, so it brings no new fingerprint to the list.

Once the script walks every install, running or not, compare its output with **Certificates** on the tunnel's page and resolve any CA that nobody can account for.